# Worked example: a restock run from a clipboard count

The restock skill belongs to Anthropic's Small Business plugin and lives at `small-business/skills/restock` in the anthropics/knowledge-work-plugins GitHub repository. This example follows its instructions for a hypothetical owner who has a sales export and a stock count taken by hand.

**The inputs.** The owner uploads a sales CSV and the count. The skill treats that pair as fully supported, on the grounds that plenty of businesses count on a clipboard and such counts are legitimate data. Sales velocity (how fast each item sells), stockout dates, reorder sizes, the purchase order (PO) and the vendor email come out as they would with a connected store. The entry for the books becomes an import file.

**Three awkward items.** Suppose the data contains these:

1. *An item with no sales.* Its velocity is zero, so Claude is told not to reorder it.
2. *An item with a shipment on the way.* The inbound quantity must be subtracted before the reorder is sized. The skill's stated reason is that ordering a slow item twice buries cash for years.
3. *An item with very little sales history.* Claude is told not to make up a velocity, a lead time or a stockout date for it. The shortage of history is reported against that SKU, meaning that individual stock item.

**The result.** Under the default output, the plan is an HTML page in the plugin's house style. Its lead stat tile shows the total dollars committed. Each SKU has a row with velocity, stockout date and reorder size set in tabular-nums, and the second item above carries a pill marking it as already inbound. The PO documents and the import file accompany the page as working files, and neither counts as a second deliverable.